**Question:** Claude for Android, want Pro. Where do I even start?

**Answer:** Start with the side menu. Launch Claude for Android, open the side menu, and look at the bottom of it. There you tap the gear icon, which on your screen might instead show your initials or your photo. That tap takes you to Settings, which is where the Claude Pro upgrade lives. Once you are in Settings, you will find either a "Want more Claude?" card with an "Upgrade" button or a "Claude Pro" card with a button beginning "Get Pro plan."